`anthropic.NewClient` accepts several OpenTelemetry client options together in the Anthropic Go SDK. The call below passes two of them:

```go
client := anthropic.NewClient(
    option.WithTracerProvider(provider),
    option.WithOpenTelemetryTracesContentMode(option.OpenTelemetryContentModeContent),
)
```

`option.WithTracerProvider` gives the client its tracer provider, the object that creates spans. `option.WithOpenTelemetryTracesContentMode` sets the content mode for the client's traces. The resulting client has both settings from a single constructor call.